# Timeline of a math lookup in `k12-lesson-differentiation`

The `k12-lesson-differentiation` skill for Claude for Teachers lists six Learning Commons Knowledge Graph tools for Mathematics. All of them come into play before any tiered lesson is drafted, in the order below.

**First: the standard.** `find_standard_statement` identifies the academic standard, as it does for every subject. `academicSubject` and `jurisdiction` (the U.S. state) are supplied when known. Claude is told to take away the statement text verbatim, the `code`, and the `caseIdentifierUUID`, an identifier that is stored because later calls require it.

**Next: what surrounds the standard.** Three tools take that identifier: `find_standards_progression_from_standard`, `find_misconceptions_for_standard` and `find_learning_components_from_standard`. The last is optional and intended for the teacher plan:

```
find_learning_components_from_standard(caseIdentifierUUID)
```

It provides as many as 5 sub-skill descriptions. They are checked against rule R2, under which every component must appear across all tiers.

**Then, on two conditions: the curriculum lesson.** `find_curriculum_lessons` is called with `author="Illustrative Mathematics"` only if Illustrative Mathematics is the confirmed curriculum and the teacher named the lesson instead of uploading or linking it, the case called Scenario B3. A lesson given by position is looked up with `ordinalName="Grade N, Unit N, Lesson N"` after abbreviations are expanded. One given by title is looked up with `lessonName`, using content words from the title and leaving out grade, unit and lesson numbers.

**Last: the lesson's materials.** `find_materials_for_lesson`, the sixth tool, retrieves the materials for the lesson that was found.